Diego's agent starts on `claude-sonnet-5`, moves to `claude-opus-5` for a hard step, and should then go back. He called the model switch with empty parentheses, expecting a return to the model he began with.

In a Claude Agent SDK session started with streaming input, calling `setModel()` (TypeScript) or `set_model()` (Python) without an argument selects Claude Code's default model, not the model passed in options. To restore his original choice on his Python `ClaudeSDKClient`, he names it:

```python
await client.set_model("claude-sonnet-5")
```

A switch can also affect the permission mode, the setting for what the agent can do without approval. If the session is in auto mode and auto mode doesn't support the new model, the session changes to `default` mode.